Overstappen.nl, a plugin in the Claude marketplace, names three key features in its listing. The first is comparing energy rates, for both electricity and gas, from major Dutch suppliers. The second is receiving tailored recommendations based on the user's consumption or needs. The third is viewing interactive comparison widgets directly in the chat.